Low effort on Claude, meaning the `low` level of the parameter for thinking, tool calling and self-verification, hurts some model and task pairs far more than others. Claude Fable 5.2 gave up 3.3 points against `high` on DeepResearch Bench II, where `high` cost 3.2 times as much, and 4.3 points on an internal defect-search benchmark, for 37% less. Claude Opus 5.5 gave up 34 points against `medium` on that defect-search benchmark, at about a fifth of the cost, and 13.3 points on DRACO. Measure the model you ship.